Getting a ready-made skill into your skills list in Claude takes a few clicks. Go to Customize > Skills and press "+", which offers the option "Browse skills." Choosing that option shows the available skills, and you click "Add" on the one you want. The catalog that you are browsing at this point is Claude's Skills directory.